No HubSpot deal field changes until the user explicitly agrees, and such writes happen only on the cleanup path. Under that rule in Anthropic's Small Business plugin, the user may be offered updates to a deal's next step (`hs_next_step`), close date (`closedate`) or `amount`. A further kind of proposal adds participants who are missing from the deal as associated contacts, which likewise needs approval. The skill making these proposals is `crm-autopilot`.